# How to plan a request hook for a self-hosted Agent Proxy

A request hook limits what Anthropic receives from Claude Tag sessions whose traffic goes through a self-hosted Agent Proxy, the public beta proxy that you run for a self-hosted environment.

1. **Install it on the proxy's machine.** The hook sees a request before the proxy sends Anthropic its check, the description of the request that precedes forwarding.
2. **Set the body size limit.** The hook can see the request body up to a limit you can set.
3. **Decide which requests to block or answer.** A request that the hook blocks, or answers itself, isn't sent to Anthropic.
4. **Write the hook's replies carefully.** What it returns goes to the session and can show up in the session's transcript.
5. **Account for what Claude writes.** The command that made a blocked request still reaches Anthropic, as does the rest of what Claude writes in the session.

## Traffic outside the hook's view

The hook covers hosts other than `api.anthropic.com`. Connections to the Anthropic API carry model calls, claude.ai connector calls, and the transcript, and by default the proxy decrypts them.

On those connections, the proxy holds in memory the runner and session tokens that the Anthropic API accepts directly. By default, the runners (what sessions run on inside your network) and their sessions have tokens that work only through a self-hosted Agent Proxy for their environment. Some runner tokens are usable without the proxy, including the secret a runner starts with. The proxy sees that secret, whether it is the environment secret or an on-demand runner's single-use secret, and passes it to Anthropic for checking.